**Q: My Claude profile says "Anthropic has turned off your profile for now." How do I contest this, and will it come back as public?**

That message appears when Anthropic turns off a Claude profile. If you think it's a mistake, or you've fixed the problem, reply to Anthropic's email and explain, or contact support. Should the restriction be lifted, your profile stays private until you make it public again yourself.

The same two channels apply to other changes Anthropic makes to a profile or username. If you made a mistake in your own username, you can contact support about that too, but a change isn't promised. Claude profiles and usernames are in beta on Ultra plans.